**Recording what a session consumed**

Each month Olga, who tracks engineering spend at a consultancy, estimates what individual agent jobs consumed by timing them with a stopwatch app and guessing at token counts.

The example session returned by the beta Archive Session endpoint for Managed Agents on Amazon Bedrock reports these figures in `usage` and `stats`:

```json
"stats": { "active_seconds": 0, "duration_seconds": 0 },
"usage": {
  "active_seconds": 0,
  "cache_creation": {
    "ephemeral_1h_input_tokens": 0,
    "ephemeral_5m_input_tokens": 0
  },
  "cache_read_input_tokens": 0,
  "input_tokens": 0,
  "list_cost": { "amount": "2500", "currency": "USD" },
  "output_tokens": 0,
  "server_tool_use": {
    "web_fetch_requests": 0,
    "web_search_requests": 3
  }
}
```

Token counts, cache reads and cache creation, list cost, and web fetch and search requests all sit under `usage`. `active_seconds` appears in both objects, while `duration_seconds` appears only in `stats`. Olga's import script treats `list_cost.amount` as a string, since it arrives in quotes, and saves `currency` beside it.